**Setup token or your own CA: what each means for Argo CD syncs of the MCP tunnel stack**

The Claude Enterprise MCP tunnel stack includes a setup component that writes the certificates into a Secret named after the Argo CD Application. Every full sync runs that component unless `setup.skip` is `true` or the install uses your own server certificate. How much attention those repeat runs need depends on who creates the certificates.

| | Setup token | Your own CA |
| --- | --- | --- |
| Repeat runs | No API call after the first successful run | Can give running pods an untrusted certificate after certain changes |
| After the first sync | Syncs work without the token | Set `setup.skip: true` and sync again |
| Extra Secret to protect | Not applicable | The CA's Secret, kept out of the Application's manifests |

With a setup token, the token is no longer needed for syncing once setup has succeeded, because the component stops calling the API.

With your own CA, two precautions apply. The first is about storage: a Secret that sits in the Application's manifests can be removed by a prune or a cascading delete, so the CA's Secret belongs outside them. The second is about repeat runs. The component can't check your CA or your domain against the tunnel, so if the CA's Secret or `tunnel.domain` has changed, a run can give the running pods a certificate that the tunnel doesn't trust. After the first sync, put this in the chart values and sync again:

```yaml
setup:
  skip: true
```

A few events, such as a new CA or a new cluster, require one full sync with the value at `false` before it goes back to `true`.